# Decision Guide: Which Conditional Zoom Team Chat Variables Apply?

Several variables for a Zoom Team Chat app depend on how the app works. The questions below follow the Team Chat environment variable reference in the partner-built Zoom plugin for Claude, which is kept in Anthropic's knowledge-work-plugins repository. "Standard keys" means the entries that the reference lists for a `.env` settings file.

**Does the app use the OAuth code flow?** If so, it needs `ZOOM_REDIRECT_URI`. This key holds the callback URL for installs and auth, and Zoom Marketplace's OAuth redirect/allow list is the place to find it.

**Does the app have chatbot flows?** Those flows call for `ZOOM_BOT_JID`, the target bot identifier. According to the reference, it is found after setup, in the Team Chat app/chatbot configuration.

**Is this an older app on the legacy verification path?** That is the only case for `ZOOM_VERIFICATION_TOKEN`, which is labeled legacy only and is located in Zoom Marketplace's legacy fields for older apps. The reference advises preferring secret-token signature verification, which uses `ZOOM_SECRET_TOKEN`, over the legacy verification token.

**Is the variable an access or refresh token?** `ZOOM_ACCESS_TOKEN` and `ZOOM_REFRESH_TOKEN` are classed as runtime-only values. The reference lists them apart from the standard keys.

As an example, take a Team Chat app that uses the OAuth code flow and chatbot flows and has no legacy verification path. The first two questions add these entries to its `.env` file, while the third adds nothing:

```
ZOOM_REDIRECT_URI=
ZOOM_BOT_JID=
```